Asking a user to approve a plan while the target toolchain is broken would just postpone the failure, so Anthropic's Code Modernization plugin tests the tools first when rewriting a module. Claude confirms that the runtime, package manager and test framework answer, for example `java -version` with `mvn -v`, `node -v` with `npm -v`, or `python3 -V` with `pytest --version`. A missing response means stopping, listing what needs installing, and referring the user to `/code-modernization:modernize-preflight $system $target_stack`. This mandatory check opens Step 0 of the `modernize-transform` command.